**Contents of a model migration update**

A model migration update in Claude Managed Agents (beta) is a single request with up to three parts. The first is `model` (`Model` in C# and Go), sent as an object holding the new model's ID and each setting you chose:

```python
model={
    "id": "claude-opus-5-6",
    "effort": "medium",
    "inference_geo": "us",
}
```

The second part is any prompt change drafted for the new model. The third is any change to the advisor, the second model that the agent consults. Send them together in the same update.